**Giving Claude Code a lasting memory of a project**

If you want Claude Code to remember facts about a project from one session to the next, write them in a Markdown file and place it in the project's root directory. Every new session picks the file up automatically, much as a newcomer to the codebase would go through an onboarding script. This file is named CLAUDE.md.